**Can I just let a tool exception bubble up and end my async tool loop?**

*My cleanup runs in `finally` anyway, so I figured exceptions were harmless.*

They aren't. In an async tool loop on the Claude Messages API, when a quick tool fails or a slow tool can't start, catch the error and answer that call with a `failed` result. In Python, the shape looks like this:

```python
{
    "type": "tool_result",
    "tool_use_id": call.id,
    "content": "api: the test run could not start.",
    "status": "failed",
}
```

If the error ends the loop, a program built like Anthropic's tutorial loses Claude's response, along with any late results (final outputs of background calls) that it was about to send. The calls those results belong to stay `running` in the history. Sending that conversation again can then return the `unexpected tool_use_id` error.